# Troubleshooting: Test setup fails at the IAM roles for EFS customer-owned storage

**Applies to:** customer-owned storage on Amazon S3 for Enterprise Frontier Safeguards (EFS, beta) on Claude Platform, which keeps a workspace's Sealed Safety Data in your own bucket.

**Symptom.** **Test setup** in the Claude Console fails at the IAM roles, although their trust policies look correct.

**One cause.** Your AWS organization has a resource control policy (RCP) that denies AWS STS actions to outside principals. AWS then rejects Anthropic's attempts to assume the roles regardless of the trust policies. If no such RCP exists, this entry doesn't apply and no exception is needed.

**Confirm it.** An account created with **Sign up for AWS (new)** has this kind of RCP, because AWS manages the policies of the organization it belongs to. Look for the statement `DenyAnyoneOutsideMyOrgAndAWS` in `ManagedAccountResourceControlPolicy`, and read "Managed policies for your organization" in AWS's documentation before trying to change it. For any other account, ask the team that manages your organization's policies.

**Fix.** Have that team add Anthropic's account to the statement that denies outside principals. The condition ends up like this, with `aws:PrincipalAccount` beside the organization ID:

```json
"StringNotEqualsIfExists": {
  "aws:PrincipalOrgID": "o-exampleorgid",
  "aws:PrincipalAccount": "804820989669"
}
```

When the statement already has accounts under `aws:PrincipalAccount`, append `804820989669` to the existing list and don't add a second line. Then run **Test setup** again.

**If a tighter exception was tried.** The line above covers every principal in Anthropic's account, for all actions and resources in the statement. A narrower version should be enough, but the account-wide form is the only one with which Anthropic has seen **Test setup** pass.